**Q: Stuck on the Data retention page. I selected our default workspace, and the Claude Console tells me its retention is handled at the organization level. Is that a dead end?**

No. When the Claude Console reports that the default workspace's retention is managed at the organization level, enable 30-day retention on a different workspace. On `platform.claude.com/data-controls/retention`, pick that workspace from the dropdown, select **Standard data retention** (named **Anthropic managed** in some organizations), click **Save**, and accept the terms in the confirmation dialog. Retention turns on only after you accept. The setting covers that workspace's requests to every model. If your Business Associate Agreement covers protected health information (PHI) only under zero data retention, don't send PHI through that workspace.